**To create a task through Zoom's API, I'd guess I POST to the same path I use to list tasks. Correct?**

Correct. The Zoom Tasks API uses the path `/tasks/items` for both actions, and the HTTP method decides which one runs. As listed in the Tasks reference of the Zoom plugin in Anthropic's knowledge-work-plugins repository:

```
GET  /tasks/items    List tasks          getMyTasks
POST /tasks/items    Create a new task   createTask
```

The last column is the operation ID, the identifier given to each endpoint operation. Listing goes by `getMyTasks`, while creating goes by `createTask`. Both paths are relative to the base URL `https://api.zoom.us/v2`.